**`env` in `.claude/settings.json` for project cloud threads**

The `env` setting in a repository's `.claude/settings.json` is not applied in cloud threads of a Claude Code project. To give shell commands an environment variable, set it in the cloud environment. The cloud environment is the configuration each new cloud thread starts in, and you pick it in **Project settings > Environment**. Projects are in public beta on Pro, Max, Ultra, Team, and Enterprise plans.